**My search tool returns messy results, and I'd love for Claude to mull them over before its next move. Which thinking option gives me that?**

Adaptive thinking does. On every Claude model that has adaptive thinking, Claude thinks after a tool result when that result calls for it, which means the step is available but isn't guaranteed on each request.

The other Claude API thinking types behave differently at that point in the loop. Extended thinking, which is deprecated, appears after a tool result only with a beta. The `"between_tools"` type gives no reasoning there, though progress updates come back with text. The `"disabled"` type gives no thinking at all. For reasoning over search output without a beta, adaptive thinking is the fit.